An online auction house shares one Java client between two jobs: quick answers to bidders, and overnight batch requests that write lengthy catalog essays. On Claude Opus 5.5 the first job asks for faster output and the second asks for extra output room. Either option can fail on Claude Opus 5.6.

The bidder job sets `speed: "fast"` to request fast mode. If fast mode isn't available for a Claude Opus 5.6 request, that setting returns an error, so the team should check availability before switching and update the requests that ask for it.

The catalog job sends the `output-300k-2026-03-24` beta header, which raises the batch output limit on Claude Opus 5.5. Claude Opus 5.6 gets nothing from the header, and a request above the standard limit returns an error. The team must keep `maxTokens` (`max_tokens` in the API, `MaxTokens` in C# and Go) within that limit.